**No connector directory in Claude for Excel, PowerPoint, Word or Outlook**

A user who finds no directory to browse and no way to add a connector in a Claude Office add-in is seeing the third-party platform behavior, which applies on Bedrock, Vertex AI, Microsoft Foundry and LLM gateways, and to organizations that manage the add-in from the Enterprise Admin Console. There, the admin sets the list by configuring remote MCP servers, and only those servers act as connectors. S&P, FactSet and other connectors are offered on the Claude account sign-in path.